One question in Nadia's test set keeps failing: her pharmacy-supply assistant sends a product code without its prefix. She is tempted to rename the tools, reword every description, and reorganize the parameters in a single pass.

For tool use with the Claude Messages API, the way to fix one failure is narrower. A tool definition is the JSON that describes a tool to Claude, and it has four parts: `name`, `description`, `input_schema`, and the optional `input_examples`. Nadia finds the part that's at fault, changes only that part, and reruns her eval, the fixed set of scored test questions with known right answers. A value in the wrong format points to the schema and the examples, so she states the code format in that parameter's own description and adds `input_examples`. The tool names and main descriptions stay as they are while the eval runs again.